With Claude Mythos 5.2, adaptive thinking is always on. In this mode the amount of thinking is the model's own decision, and the effort parameter is the developer's way to steer it. Extended thinking is a different mode, in which `budget_tokens` is set manually, and it belongs to earlier Claude models. Mythos 5.2 is open only to verified organizations.